**What does /recruiting-pipeline do, and where does it come from?**

`/recruiting-pipeline` is a skill that tracks and manages recruiting pipeline stages. It ships with the Human Resources plugin for Claude Cowork, alongside other recruiting skills. These skills come already structured to compare interviewer scorecards against a rubric and to surface where interviewers agree and where they split, which suits them to preparing an interview debrief.

Treat them as a starting point, since you can customize a plugin skill with your own practices and expertise. Where an admin manages plugins, the Human Resources plugin might not be available to you yet.